**Q: Someone renamed a Claude chat yesterday and its `updated_at` didn't move. I assumed any edit bumps it. Is this a bug?**

That behavior is expected. The chat-level `updated_at` timestamp in the Get chat messages response of Anthropic's Compliance API (`GET /v1/compliance/apps/chats/{claude_chat_id}/messages`) is updated by three kinds of event. It changes when the chat receives a new message, when the chat is moved into or out of a project, and when the chat is deleted in claude.ai.

Other edits, renaming among them, are not guaranteed to change it. A sync job that relies on `updated_at` alone can therefore miss a new title. To detect a rename, compare the chat's `name` field with the value you stored earlier, keeping in mind that `name` is empty when `deleted_at` is set.